**Q: Our directors like things short. Surely a resolution saying the board "approved the transaction" is enough when drafting with the corporate-legal `/written-consent` skill?**

The skill takes the opposite view. Its drafting notes, in Anthropic's claude-for-legal repository, tell Claude to be precise because vague resolutions create problems in due diligence. They use your phrase as the bad example: "Approved the transaction" is not useful. The version the notes hold up as useful is "Approved the Asset Purchase Agreement dated [date] between [Buyer] and [Company], substantially in the form attached hereto as Exhibit A". That wording identifies the agreement, its date, the parties and the exhibit where the document is attached.